The prefix guarantee of Claude Managed Agents event deltas (beta) covers what accumulated preview text contains. Take a preview's deltas, group them by `(event_id, index)`, and join them in the order they arrived. The result is a prefix of `content[index].text` in the buffered event, meaning that it matches the beginning of that text. The guarantee stops short of completeness: deltas might be shed under load, so the joined string can be less than the whole text.